To stop Claude from making a particular tool call in Claude Code, or to allow one, use the `permissions` or `hooks` key. To have your own script run before or after tool calls, use `hooks`. To give the session environment variables, use `env`. All three keys go in the same file, `settings.json`, which also stores model defaults. That file can sit in a project's `.claude/` directory for one project or in `~/.claude/` for all of them.